**Can a project's Claude Code settings turn on tracing in Claude Desktop Code sessions?**

*One of our developers enabled tracing in their project's Claude Code settings, but nothing reaches our collector from Claude Desktop on 3P. I assumed Claude Code settings would win. Is something broken?*

Nothing is broken. Once `otlpEndpoint` is set in Claude Desktop on 3P (third-party deployments), the managed-configuration key `otlpTracesEnabled` ("Export traces", since version 1.22209.0) is the only thing that decides whether tasks and Code sessions export OpenTelemetry traces. If that key is unset or `false`, traces stay off. A user's Claude Code settings can't change that, a project's Claude Code settings can't, and managed settings that turn tracing on can't either. To get the traces, set `otlpTracesEnabled` to `true` in the Claude Desktop configuration.